**Raw-schema structured outputs beyond the 4 generation**

Structured outputs with a raw JSON schema, where Claude's reply follows a schema passed as plain JSON, are supported on fourteen models in addition to the supported Claude 4-generation ones:

- Fable: `claude-fable-5-2`, `claude-fable-5-1`, `claude-fable-5`
- Mythos: `claude-mythos-5-2`, `claude-mythos-5-1`, `claude-mythos-5`, `claude-mythos-preview`
- Opus: `claude-opus-5-6`, `claude-opus-5-5`, `claude-opus-5`
- Sonnet: `claude-sonnet-5-6`, `claude-sonnet-5-5`, `claude-sonnet-5`
- Haiku: `claude-haiku-5-5`